**EFS bucket key: direct KMS encrypt/decrypt calls from the verify, transcripts or review role. Allowed?**

The policies do not allow that. The Amazon S3 Terraform setup file for a customer-held bucket with Enterprise Frontier Safeguards (EFS) on Claude Platform grants these three roles `kms:GenerateDataKey` and `kms:Decrypt` on the bucket's KMS key only through S3. Each policy carries the same statement:

```hcl
{
  Sid       = "EncryptAndDecryptThroughS3"
  Effect    = "Allow"
  Action    = ["kms:GenerateDataKey", "kms:Decrypt"]
  Resource  = aws_kms_key.retention.arn
  Condition = { StringEquals = { "kms:ViaService" = local.s3_via_service } }
}
```

The `kms:ViaService` condition is what ties both actions to S3, and `Resource` limits them to the one key that encrypts the bucket. Separately, the verify role has `kms:DescribeKey` on that key without the condition, a call Anthropic did not make when the file was written.